**Reporting an internal fault on an MCP server that supports tasks**

An MCP server that implements tasks (asynchronous handles that clients poll for a tool call's result) and hits an internal error has two things to get right. The message ought to tell the client what caused the error, which is a SHOULD-level recommendation. The reply itself has to be a standard JSON-RPC error, a MUST-level rule, with the code `-32603` (Internal error). Both points are set out in the Tasks Extension proposal, SEP-2663, created 2026-04-27. Protocol changes made after it reached Final status are found in the current specification and its changelog.